The model section of the claude-for-manufacturing geometry estimate requires three fields: `origin`, `cad_backend` and `document_integrity`. The `cad_backend` is `fusion` or `none`, with `none` used on `hand_entered` and on `customer_step` when the STEP was read as text without CAD. On hand-entered estimates, `document_ref` (the new Fusion document the model lives in) and `generated_at` are null. `model_checks`, which may be null, holds the bounding box and volume read back from the model and the hand calculation they were checked against, each with its unit.